A Go program that finds `""` where a conversation summary should be has hit the same case that Java reports as `Optional.empty()`, Python as `None`, Ruby as `nil` and raw JSON as `null`. The Claude Messages API paused without writing a summary, and the right response is to continue with the original messages intact. The empty field is the `content` of the `compaction` block (`Content` in Go and C#), and the pause comes from `pause_after_compaction` in beta threshold compaction (`compact_20260112`), which halts whether or not a summary was produced.